Two Claude models offer a choice between adaptive thinking (the model picks when and how much to think) and legacy manual extended thinking (the request supplies `budget_tokens`): Claude Sonnet 4.6 (`claude-sonnet-4-6`) and Claude Opus 4.6 (`claude-opus-4-6`). With Claude Opus 4.7 (`claude-opus-4-7`) and Claude Opus 4.8 (`claude-opus-4-8`), adaptive is the single supported thinking mode. None of these four thinks unless asked, so a Messages API request that needs thinking has to include the `thinking` parameter.